`"oversized_image": "error"`, set inside the `transformations` field of an image block in a Claude Messages API request, makes the API reject an image that it would otherwise shrink. Without that opt-in, Claude resizes oversized images automatically. The automatic behavior stops at the API's request limits, beyond which the request fails with a validation error. Screenshots and zoom images returned to the computer use and browser use toolsets are also rejected when oversized.

```json
{
  "type": "image",
  "source": { "type": "base64", "media_type": "image/png", "data": "..." },
  "transformations": { "oversized_image": "error" }
}
```